A marketing manager wants fresh slogan ideas from Claude, free of anything Claude remembers about her past campaigns. She also wants to return to the ideas next month. Her workaround has been to use an incognito chat and paste the results into a notes file.

A better fit is a regular chat with memory turned off. Before sending the first message, she opens the "+" menu and turns off "Memory". Claude neither uses nor adds to memory in that conversation.

The difference lies in what is kept. An incognito chat is a temporary conversation that isn't saved to chat history or to memory. A chat with "Memory" off stays in her history, and Claude can still find it when searching past chats from her other conversations.